**The version you want served: three ordered cases for changing it**

In Plugins API release pipeline setup, the version you want served can be replaced when its content scan blocks it. Use the first case that fits:

1. Another stored version has the desired content: check that version's scan.
2. The plugin is not pinned and the scan does not withhold its served version: complete setup with the served version, then upload the new version as a build.
3. Anything else: upload a new version and check its scan.

If case 3 yields the same result and the files need no further change, contact support and do not upload again.